`option.WithBaseURL()` is how Go code sets the base URL of the standard Anthropic SDK client, and it is one of several spellings of the same setting. To reach Claude on Amazon Bedrock's `bedrock-mantle` endpoint, the value is `https://bedrock-mantle.{region}.api.aws/anthropic`. This route authenticates with bearer tokens only, not SigV4.

| Language | Base URL option |
| --- | --- |
| Python, Ruby | `base_url` |
| TypeScript | `baseURL` |
| PHP | `baseUrl` |
| C# | `BaseUrl` |
| Go | `option.WithBaseURL()` |
| Java | `.baseUrl()` |
| Rust | `.base_url()` |